When a client exhausts the slots available to it, the only party that loses service is that same client. The reason is that `srt-proxy`, the command that runs the Anthropic Sandbox Runtime HTTP proxy without a sandboxed child, has just one sandboxed client to serve. Slot exhaustion there is self-inflicted, since no second client shares the proxy.